# Counting distinct third-party plugins in Claude Code telemetry

With default redaction, every plugin that isn't built in or from an official-tier marketplace shows the same name, `third-party`, on Claude Code's `plugin_loaded` OpenTelemetry event, so names alone can't tell them apart. Counting them is still possible, because the event keeps a per-plugin identifier even while names are hidden. An administrator tallies the distinct values of that identifier, the `plugin_id_hash` attribute.